**Why a session may get no worker under openshell-policy**

A signed ceiling on network access covers only traffic that passes through the sandbox. A Claude Managed Agents agent equipped with MCP servers, web search or web fetch has routes that never enter it. The openshell-policy reference in anthropics/claude-quickstarts follows the rule that what is not governed is not admitted. If a session's resolved agent has MCP or web tools, no worker serves it, with one exception: the profile for that kind of agent may accept those tools. The refusal is made by `admit`, and the profile setting is `outside_routes`.